A hiking planner written in Go already has a function that turns an address into map coordinates. Its developer wants Claude to ask for that lookup when a user mentions a trailhead.

Tool calling covers this: the request describes a function that Claude may ask the program to run. The Anthropic Go SDK describes it with `anthropic.ToolParam`, giving a name, a description and an input schema. Each tool is then wrapped in `anthropic.ToolUnionParam` through `OfTool`, which takes a pointer.

```go
toolParam := anthropic.ToolParam{
	Name:        "get_coordinates",
	Description: anthropic.String("Accepts a place as an address, then returns the latitude and longitude coordinates."),
	InputSchema: GetCoordinatesInputSchema,
}
tools := []anthropic.ToolUnionParam{{OfTool: &toolParam}}

message, err := client.Messages.New(context.TODO(), anthropic.MessageNewParams{
	Model:     anthropic.ModelClaudeOpus5_6,
	MaxTokens: 1024,
	Messages:  messages,
	Tools:     tools,
})
```

`GetCoordinatesInputSchema` is an `anthropic.ToolInputSchemaParam` defined elsewhere in the program, and `messages` is the conversation. The wrapped slice goes in the `Tools` field.